**If I send a patch to anthropics/anthropic-sdk-go, what license does my code end up under?**

It falls under the Apache License, Version 2.0. The CONTRIBUTING.md of the repository, which holds the Anthropic SDK for Go, puts it this way: "By contributing to this repository, you agree that your contributions are licensed under the Apache License, Version 2.0". In that wording, the act of contributing is what signals your agreement. The same sentence refers readers to the `LICENSE` file in the repository, which is the place to read the terms before you submit a change.